In a build-automation bot, Claude asks to change into a project folder and, one turn later, asks to run the tests. The tests fail because the developer's code launched a fresh shell for the second command, back in the starting directory.

The Claude API's bash tool and text editor tool are client-executed. Claude returns a `tool_use` block that describes the action it wants. The application performs that action locally and sends the outcome back in a `tool_result` block. The API is stateless, so the shell session or filesystem has to be maintained by the application between turns.

For this bot, the fix is to keep one shell session alive across the turns and run each bash `command` in it. The same holds for the text editor: the application keeps the files in place from one turn to the next.